Five percent of a $2 base input price is $0.10 per million tokens, which is what Claude Sonnet 5.5 charges for tokens served from the cache. Claude Sonnet 5.6, Claude Opus 5.5 and Claude Opus 5.6 use that same 5% share. It drops to 2.5% on Claude Mythos 5.1, Claude Mythos 5.2, Claude Fable 5.1 and Claude Fable 5.2, while other models follow the general 10%. This model-dependent charge is the prompt caching read price.